A recipe app streams cooking advice from the Claude API through a hand-written HTTP client. The company is moving to AWS billing, and the developer expects to rewrite both the request builder and the stream parser.

Claude in Amazon Bedrock, on the `bedrock-mantle` endpoint, accepts the same request body shape as the Claude API and uses standard SSE (server-sent events) streaming. Its URL follows this pattern, with `{region}` replaced by an AWS region such as `us-east-1`:

```
https://bedrock-mantle.{region}.api.aws/anthropic/v1/messages
```

The model is named with an ID such as `anthropic.claude-opus-5-5`:

```json
{
  "model": "anthropic.claude-opus-5-5",
  "max_tokens": 1024,
  "messages": [{"role": "user", "content": "What can replace buttermilk?"}]
}
```

The developer updates the URL and model ID, and authenticates with AWS, either by signing requests with AWS credentials or by sending a bearer token (an Amazon Bedrock API key).